`GtkVideoRenderer` is the GTK integration example in the Zoom Video SDK for Linux guide of the partner-built Zoom plugin. It implements `IZoomVideoSDKRawDataPipeDelegate` and relies on the GLib main loop for thread safety. When `onRawDataFrameReceived` fires, it passes the `YUVRawDataI420*` frame to `g_idle_add`, which marshals it to the main thread. There the GTK UI is updated and the callback returns `G_SOURCE_REMOVE`.

```cpp
class GtkVideoRenderer : public IZoomVideoSDKRawDataPipeDelegate {
    void onRawDataFrameReceived(YUVRawDataI420* data) override {
        // Marshal to main thread
        g_idle_add([](gpointer user_data) {
            YUVRawDataI420* data = (YUVRawDataI420*)user_data;
            // Update GTK UI safely
            return G_SOURCE_REMOVE;
        }, data);
    }
};
```